**Trimming one small tool schema would shave a sliver off our Claude API bill. Worth running the eval for it?**

Probably not. An eval cycle means applying one change, running your evaluation against Claude, and keeping or reverting the change, and every such run spends real API money. A cost lever earns that cycle only when two things hold. Its savings ceiling, the most it could possibly save, must be more than a small fraction of the bill. The ceiling must also be large enough to repay the validation runs and the effort of doing them. A sliver of the bill fails the first test. Expect many cuts like this one, since most levers do not earn a place on any given workload.